**Bash tool inputs: which field is required, and when**

The bash tool (`bash_20250124`) in the Claude API has a conditional requirement on its inputs, which Claude sets when it asks an application for shell work. `command`, the bash command to run, is required unless `restart` is being used. `restart` is optional and is set to `true` to restart the session. A handler has to accept both resulting shapes.

Run a command:

```json
{"command": "ls -la *.py"}
```

Restart the session:

```json
{"restart": true}
```